**Q: I spent ages tuning my personal Claude Code preferences and assumed they'd follow me into cloud sessions. Do they come along?**

Your copies of those files aren't read there. Personal Claude Code settings live in two places: user settings in `~/.claude/settings.json`, which cover every project on your machine, and project local settings in `.claude/settings.local.json`, which cover only you in one project. Both files stay on your machine, while a cloud session runs in a cloud environment on a fresh clone of the repository, and the local file isn't part of that clone. To change a setting for a cloud session, set an environment variable on the environment. In a session that reads the repository's `.claude/settings.json`, committing the key to that shared file also works.